`create` and `create_stream` on `client.beta().messages()` are two methods of the Anthropic Rust SDK that share an endpoint and an input type. Both send `POST /v1/messages`, and both accept `MessageCreateParams`. They differ in what awaiting the call produces: `create` returns one `BetaMessage`, while `create_stream` returns an `EventStream<BetaMessageStreamEvent>`, a stream whose items are `BetaMessageStreamEvent` values.

```rust
// params is a MessageCreateParams
client.beta().messages().create(params).await        // BetaMessage
client.beta().messages().create_stream(params).await // EventStream<BetaMessageStreamEvent>
```